**Q: Top-level layout of `compliance-tracker.yaml`?**

Three blocks. The tracker kept by the entity-compliance skill in Anthropic's claude-for-legal corporate-legal plugin is divided into `metadata`, `custom_jurisdictions` and `entities`.

```yaml
metadata:
  company: "[Company Name]"
  generated: "[date]"
  last_updated: "[date]"
  last_audit: "[date or null]"

custom_jurisdictions:   # manually added — US states or countries not in built-in reference table
  []                    # populated when a new jurisdiction is encountered
```

`metadata` names the company and records when the file was generated, last updated and last audited; `last_audit` can be null. `custom_jurisdictions` holds US states or countries added by hand because the skill's built-in reference table lacks them, and it stays an empty list until such a jurisdiction comes up. `entities`, the third block, lists the company's legal entities along with their jurisdictions and filings.